**Q: My company gave me Claude Desktop on third-party (3P). I'd like Claude to check with me before it goes to the web. Can I set that myself?**

Yes, you can make Web Search or Web Fetch stricter than your admin's configuration, though never looser. Go to **Plugins > Your plugins > Show all** and set **Web search** or **Web fetch** under **Built-in tools**. Alternatively, open the message box's **+** menu and select **Plugins**, then **Connectors**. Each setting covers your sessions in the Claude and Code tabs:

* **Default**: the configuration and the session's permission mode decide whether Claude asks first.
* **Always ask**: Claude asks before each call, including in Auto mode.
* **Blocked**: Claude can't use the tool.

**Always ask** is the one you want.